A changed website is the usual reason an automated subscription cancellation stops working, according to Chase Adams, Rocket Money's VP of AI Engineering. His team's answer is to run the cancellation as fixed code until that happens, then bring in an agent to locate the break, repair the process, and convert it back into code that runs unattended. This self-healing loop of deterministic code plus an agent is how Rocket Money automates routine work in Rowan, its financial agent built on Claude.